**Recording managed settings in Claude Code telemetry**

An administrator who wants Claude Code telemetry to show the managed settings can have them attached to managed settings resolved events. The events then carry a redacted copy along with a SHA-256 digest of the pre-redaction settings. This is off until enabled, works on v2.1.274 or later, and can't be activated from project or local settings. The variable responsible is `OTEL_LOG_MANAGED_SETTINGS`, with the value `1`.

```bash
export OTEL_LOG_MANAGED_SETTINGS=1
claude
```